**Got a fill-in-the-blanks wording for a skill description?**

The example-skill template in Anthropic's claude-plugins-official repository offers this as a good pattern for the `description` field in a Claude Code plugin skill's SKILL.md:

```yaml
description: This skill should be used when the user asks to "specific phrase", "another phrase", mentions "keyword", or discusses topic-area.
```

The quoted phrases stand for things a user might actually ask, the keyword stands for a term that signals relevance, and `topic-area` stands for the subject the skill covers. Replace each placeholder with wording for your own skill. The template stresses this field because, in its words, it "tells Claude when to invoke the skill."